At two in the morning, an on-call engineer at an e-commerce firm needs to take a compromised service offline, and nobody is sure who is allowed to approve it. Normal production changes take two weeks to sign off.

Anthropic's Zero Trust for AI agents guide calls a two-week change-approval cycle for production patches a security risk in itself. The same holds, it says, for emergency containment actions such as taking a service offline, rotating a credential or blocking a network path. The remedy is to settle three things before any incident: who can authorize these actions, how fast they can be authorized, and what evidence is required. The guide also says to practice the authorization path so it is not improvised during an incident, which is what the engineer was forced to do that night.